**Q: I set `CLAUDE_CONFIG_DIR`, and after an update Claude Code ignores my `~/.claude/CLAUDE.md` and my rules. Bug?**

No, it's a deliberate breaking change. Claude Code 2.1.347 (December 14, 2026) changed `CLAUDE_CONFIG_DIR` so that, when it's set, the instructions in `~/.claude` stop loading. Two steps keep them.

First, add this line to the `CLAUDE.md` inside the directory that `CLAUDE_CONFIG_DIR` points to:

```
@~/.claude/CLAUDE.md
```

Second, link that directory's `rules` to `~/.claude/rules`. On macOS or Linux, a symbolic link does it:

```bash
ln -s ~/.claude/rules "$CLAUDE_CONFIG_DIR/rules"
```

The first step brings back your `CLAUDE.md` instructions, and the second brings back your rules, so you need both if you rely on both.